**I've been building web apps for years but have never touched Auth0. A colleague told me the Auth0 plugin on the Claude marketplace works out which framework my project uses and sets up the matching SDK integration. Did I hear that right?**

Yes, that matches what the plugin's Claude marketplace listing claims. According to the listing, the Auth0 plugin adds authentication to any app with Auth0, and it "detects your framework, scaffolds the right Auth0 SDK integration". So there are two steps: the plugin identifies the framework your app is built on, then it scaffolds the integration, meaning it lays down the starting structure for the Auth0 SDK (software development kit) that suits that framework. "Any app" is the listing's own wording for the plugin's scope.